Each time a user uncovers a new ancestor, a genealogy assistant rewrites the conversation's opening message so that the family tree stays current. On Claude Sonnet 5.6, the next Messages API call returns a 400 error saying that a block is "bound to a different conversation".

The prefix check causes this. Claude Sonnet 5.6 responses can include `thinking` blocks, and when an application sends one back, the API confirms that everything ahead of it is unchanged: the system prompt, the tools, and each earlier message. Rewriting the first message alters that prefix, and by default the request is rejected.

The fix is an append-only history. The assistant should leave the opening message as it was first sent and report the new ancestor in a new message at the end of `messages`.